**Q: Surely Claude for Manufacturing needs my approval before it updates the Open work page, as with a configuration change?**

No. Writing to `Open work: <company>`, the private page for dashboards, paused RFQs and the supplier tracker, needs no approval gate. The plugin treats it as your working record, not plant configuration. The gates inside each workflow are unchanged. A skill changes one block, or one entry in it, with:

```
python3 -I <this skill's folder>/../../shared/scripts/plant_setup.py put --block "<block>" --entry <reference or event id> --text-file <file holding the new text> [--company "<company>"] --by <skill>
```

The `--remove` flag drops the entry. Every other block and every other file is left byte for byte, and the skill saves the page in the same turn.